While reviewing a teammate's pull request for an auction house's live bidding app, Solveig sees that every SDK include was given the same folder prefix, including the ones for chat messages and session details. She checks whether that is right.

It is not. The Windows API reference in the Zoom plugin for Claude (repository anthropics/knowledge-work-plugins) groups two headers of the Zoom Video SDK for Windows under "Message interfaces" and includes them without `helpers/`:

```cpp
// Message interfaces
#include "zoom_video_sdk_chat_message_interface.h"
#include "zoom_video_sdk_session_info_interface.h"
```

The mix-up is easy to make with chat, because the SDK also has a chat helper header that does take the prefix: `helpers/zoom_video_sdk_chat_helper_interface.h`. Solveig asks her teammate to keep the prefix on that helper line and remove it from `zoom_video_sdk_chat_message_interface.h` and `zoom_video_sdk_session_info_interface.h`.